**Q: I've got three meetings with the same customer this week. Am I right that Common Room's weekly prep skill only researches the company once?**

That's right. When a rep has multiple meetings with the same company, the briefing guide for the Common Room plugin's weekly-prep-brief skill tells Claude to research the account once and share that research across the meetings. The meetings still get distinct prep, because the guide also tells Claude to differentiate them by attendees and objectives. In your case, the three entries would draw on one round of account research and differ in who is attending each meeting and what each one is for.